The `networking` block of a Claude Managed Agents (beta) environment sets the egress policy, `unrestricted` or `limited`, for cloud containers. It does not apply when the environment uses `config: {type: "self_hosted"}`, since the container is yours and you control its egress. Self-hosted environments differ from cloud ones in two further areas: the mounting of `file` and `github_repository` resources, and the behavior of memory stores.